**I'm pretty new to DestVI. I ran the snippet below to line up my single-cell data with my Visium sample, and the count came back tiny. What's going on?**

```python
common_genes = adata_sc.var_names.intersection(adata_spatial.var_names)
print(f"Common genes: {len(common_genes)}")
```

The spatial deconvolution reference of the scvi-tools skill, part of Anthropic's bio-research plugin, attributes few common genes to different gene naming in the two datasets. The intersection compares the names stored in `var_names`, so a gene labelled with an Ensembl ID in one dataset and a gene symbol in the other is not counted as shared. The recommended fix is to convert gene names between Ensembl IDs and symbols so that both datasets use the same scheme. The step matters because DestVI, the scvi-tools method that estimates cell type proportions per spot, requires gene overlap between the single-cell reference and the spatial data.